HIPAA eligibility on Claude Platform does not extend to the feature that has Claude write a script and invoke your tools from it inside a code execution container. That feature is programmatic tool calling, and its HIPAA status is "Not eligible." The endpoint concerned is the Messages API's `/v1/messages` when the request uses the `code_execution` tool.